Anthropic's analytics agent, which uses Claude with skills (folders of markdown read on demand), lost offline accuracy after launch. In the June 3, 2026 article "How Anthropic enables self-service data analytics with Claude," the data team reported a drift from ~95% at launch to ~65% over a month, before it began treating skill maintenance as an engineering problem. The team's explanation is that skill docs describe a data model that changes daily, so unmaintained docs are wrong within weeks.